Two agents, four industry-specific implementations, and one plugin make up the package in which Anthropic collected its best practices from commerce teams. One agent is for consumers and the other for merchants, while the plugin runs in Claude Code and connects the setup to a company's own catalog. All of it lives in one forkable repo, which Anthropic's Claude for commerce page calls "an open blueprint for commerce agents on Claude."